A public relations manager at an outdoor clothing brand, Kenji spends his weeks pitching the company to outside websites. He now wonders which of those sites carry weight with the AI tools that shoppers consult, since he would prefer to spend his effort there.

One capability of the AirOps AI Marketing Platform matches his question. AirOps calls it "Earn trusted third-party placements," and describes it this way: "Identify and secure brand placements on high-impact sites that AI engines trust." The description covers two steps. The first is identifying the placements, and the second is securing them. The sites that AirOps targets are high-impact ones trusted by AI engines, which is the distinction Kenji is trying to draw. This is AirOps' account of its product, which is powered by Claude and available through the Claude Marketplace.